Admin permissions on Claude Enterprise custom roles determine what a member sees in their organization settings as well as what they can change. When a member whose role is set to "Custom" lacks a specific admin permission, the matching section doesn't appear for them. Their organization settings show only the sections that their permissions cover, so a member without any Billing permission sees no Billing section.